`unclassified_call_count` is the number of connector tool calls on the requested day that had no trusted read-only annotation, as reported by Get Connector Usage (`GET /v1/organizations/analytics/connectors`), a beta Claude API endpoint for Claude Enterprise organizations with a `read:analytics` key. Such calls are common for two reasons: the MCP spec makes the annotation optional, and the annotation is discarded when connector access controls are active. The field indicates how much of the day's classified activity the split between `read_call_count` and `write_call_count` actually covers.